**Requiring or skipping confirmation before a model switch in Claude Code**

Some people want Claude Code to stop and ask before a model change, since the change discards the benefit of the prompt cache for the next request. Others want no interruption. By default, a terminal `/model` switch is confirmed only if the cache remains warm and the last response came from some model other than the newly chosen one. In other cases no question is asked. To force the confirmation or to bypass it, use a PreModelSwitch hook.